Continuing a long Claude response from where it stopped is possible through InvokeModel for eleven models: Claude Haiku 5.5, Claude Sonnet 5, Claude Sonnet 5.5, Claude Opus 4.8, Claude Opus 5, Claude Opus 5.5, Claude Fable 5, Claude Mythos 5.1, Claude Fable 5.1, Claude Mythos 5.2, and Claude Fable 5.2. That set is the Messages API model list for the Resumable Messages beta on Amazon Bedrock (bedrock-runtime). The feature works with a resumption token, and neither Converse nor AWS GovCloud offers it.